"Can proceed; update at next policy refresh." is the advice given when a proposed practice leaves only ADVISABLE gaps in the privacy policy. A single REQUIRED gap changes the message to "Policy update should happen before this goes live." These two sentences are the timing line in the direct query output of the privacy-legal plugin's policy-monitor skill, which is published in the GitHub repository anthropics/claude-for-legal.